An ID that looks like `memstore_...` names a memory store in the Claude API, while an ID that looks like `mem_...` names one memory, meaning one text document inside a store. Fetching a memory takes both strings. In the URL of the beta Retrieve a Memory endpoint, `GET /v1/memory_stores/{memory_store_id}/memories/{memory_id}`, the `memstore_...` value goes in the `memory_store_id` path parameter and the `mem_...` value goes in the `memory_id` path parameter.